**I'd like my Zoom Windows app to print something like "Name: message" for each chat line. I'm guessing the message object tells me who sent it, so I don't need a separate lookup for the name?**

That's correct. In the Zoom Meeting SDK, a chat message is an `IChatMsgInfo` object, and it carries the sender's details. `GetSenderUserId()` returns the sender's ID as an unsigned int, and `GetSenderDisplayName()` returns the name. The text comes from `GetContent()`, while `GetChatMessageType()` returns an `SDKChatMessageType`. The Windows chat example in the Zoom plugin for Claude (anthropics/knowledge-work-plugins) prints the format you describe:

```cpp
unsigned int senderId = chatMsg->GetSenderUserId();
const zchar_t* senderName = chatMsg->GetSenderDisplayName();
const zchar_t* msgContent = chatMsg->GetContent();
SDKChatMessageType msgType = chatMsg->GetChatMessageType();

std::wcout << L"[Chat] " << senderName << L": " << msgContent << std::endl;
```